**Q: My client's spouse has a 401k outside our system. I'm guessing I'd have to supply those holdings by hand for the rebalance review?**

Correct. The portfolio-rebalance-review skill in Anthropic's Claude for Financial Advisors plugin calls these held-away accounts: accounts the household keeps outside the system being read, such as a spouse's 401k or assets at another custodian. There is no connector for outside accounts.

The skill instructs Claude to ask you whether the household has any such accounts that are relevant to wash-sale coordination or to the overall allocation picture. If you say yes, Claude requests those holdings from you manually.